The Claude Startup Stack is a set of benefits covering the tools a startup runs on, from sales to design to data engineering. Its offers come from companies building with Claude. Anthropic introduced it on October 6, 2026, as part of the expansion of Claude Startups, the program for founders building companies on Claude, and the benefits go to that program's members.